A standalone Claude Console organization is a Claude Console organization that has no parent organization, the top-level container that centralizes identity in a Claude Enterprise tenant. It is not part of any Claude Enterprise tenant. For the Compliance API, it uses Admin API keys, sent in the `x-api-key` header on requests to `https://api.anthropic.com`.